# Decision Guide: When a Gap May Not Be Truly Closed

The regulatory-legal plugin in Anthropic's claude-for-legal repository tracks gaps between regulations and company policies through its gap-surfacer skill. This guide covers the choices facing a non-lawyer who doubts that a gap is resolved.

**Could certifying go wrong here?** The skill's attorney brief lists three failure modes to test for. The certification may be overbroad, a residual obligation may be unresolved, or the company may have taken an inconsistent prior position.

**What should the attorney decide?** The brief suggests three questions: is the gap truly closed, should the company risk-accept it with a rationale instead, and is outside-counsel concurrence needed?

**Is there no attorney to ask?** The skill recommends the professional regulator's referral service as the fastest place to start.

| Jurisdiction | Starting point |
|---|---|
| US | State bar |
| England & Wales | SRA or Bar Standards Board |
| Scotland, Northern Ireland, Ireland, Canada, Australia | Law Society |
| Elsewhere | The jurisdiction's equivalent |

**Is the answer not to fix it?** The skill accepts that outcome as valid and says that it should be documented. Mode 4 records the decision:

```
/regulatory-legal:gaps --accept GAP-002
Rationale: "Requirement applies only to [condition we don't meet]. Revisit if [trigger]."
Accepted by: [name with authority]
```

The rationale template names the unmet condition that makes the requirement inapplicable and the event that should prompt a second look. The person listed as accepting must have authority. Afterwards the status reads risk-accepted, and the gap no longer appears in the open-gaps report, although its entry remains in the tracker.